API Connections - Automations.app is a plugin listed in the Claude marketplace. Its maker is Automations.app, and it appears under two categories, Data and APIs. The listing shows the developer tier Verified. In the Claude marketplace, a Verified plugin is one that comes from a developer whose identity Anthropic has verified, so the label refers to who built the plugin.